Redacta is a plugin listed on the Claude marketplace at claude.com/marketplace/plugins/redacta. It pseudonymises patient identifiers and personally identifiable information (PII) in text, meaning it swaps those values for labelled tokens, and it can later restore the originals. Its listing describes the plugin as working on-device, with the tagline stating that "nothing leaves your machine."